**`agent.*` event types on Amazon Bedrock**

Eleven event types with the `agent.` prefix exist for Managed Agents sessions on Amazon Bedrock (beta):

- `agent.message`
- `agent.thinking`
- `agent.tool_use`
- `agent.tool_result`
- `agent.custom_tool_use`
- `agent.mcp_tool_use`
- `agent.mcp_tool_result`
- `agent.mcp_elicitation`
- `agent.thread_message_received`
- `agent.thread_message_sent`
- `agent.thread_context_compacted`

Each is a value for the `types[]` filter on List Events. Naming `agent.mcp_elicitation` fails with a 400 error if the service does not support MCP elicitation.